When linking a Claude workspace to a Google Cloud Storage bucket fails, the provisioning job for a weather newsletter writer tries to undo every setting, just in case. Usually nothing needs undoing. For Enterprise Frontier Safeguards (EFS, in beta), a failed Admin API attach puts its reason in `error.details.error_code`, and the job can branch on these values:

- `storage_verification_failed`
- `human_review_on_with_external_storage`
- `approval_required`
- `baa_confirmation_required`
- `workspace_policy_violation`
- `storage_not_attachable`
- `storage_profile_mismatch`

A request that fails with any of these seven codes changes nothing, with one exception: the error's `message` may list changes that were saved. The job should log the code along with the `message` and treat the workspace as untouched unless saved changes are listed. A 503 error with no `error.details.error_code` is a separate case, in which Anthropic couldn't run its check, so try again in a few minutes.